**What is Goony in the Claude marketplace?**

Goony is a weekly planner, listed as a plugin in the Claude marketplace at claude.com/marketplace/plugins/goony. Its job is to plan your whole week directly from your chat with Claude. The listing names the kinds of things that go into that week: classes, deadlines, gym, shifts and plans with friends. In its own one-line summary, Goony "Plans your whole week (classes, deadlines, gym, shifts, plans with friends) right from your chat with Claude." The listing page offers an "Add to Claude" link for installing it.